**Worked example: converting one pixel of a Zoom Video SDK frame**

In the WinForms architecture for the Zoom Video SDK on Windows, work is split three ways. The native SDK supplies callbacks and `YUVRawDataI420` frames, the C++/CLI wrapper handles `gcroot<T^>` references and YUV→RGB conversion, and C# receives events and `Bitmap^` objects. This example follows one pixel through the wrapper, using the code in the Zoom plugin's UI Integration Guide (anthropics/knowledge-work-plugins repository).

A frame enters through the native handler `VideoPreviewHandler`, where `m_managedHandler` is the gcroot holding the wrapper:

```cpp
void onRawDataFrameReceived(YUVRawDataI420* data) override {
    ZoomSDKManager^ handler = static_cast<ZoomSDKManager^>(m_managedHandler);
    if (handler && data) {
        Bitmap^ bitmap = handler->ConvertYUVToBitmap(
            data->GetYBuffer(), data->GetUBuffer(), data->GetVBuffer(),
            data->GetStreamWidth(), data->GetStreamHeight(), ...);
        handler->OnPreviewVideoReceived(bitmap);
    }
}
```

Take the pixel at x = 5, y = 3. Y is sampled at full resolution with `yBuffer[y * yStride + x]`, so the index is `3 * yStride + 5`. U and V are sampled at half resolution in each direction with `uBuffer[(y/2) * uStride + (x/2)]` and `vBuffer[(y/2) * vStride + (x/2)]`, which under integer division means row 1, column 2.

Suppose, for illustration, Y = 120, U = 100 and V = 150. The ITU-R BT.601 integer formulas give:

- R = (298*(Y-16) + 409*(V-128) + 128) >> 8 = (30992 + 8998 + 128) >> 8 = 156
- G = (298*(Y-16) - 100*(U-128) - 208*(V-128) + 128) >> 8 = (30992 + 2800 - 4576 + 128) >> 8 = 114
- B = (298*(Y-16) + 516*(U-128) + 128) >> 8 = (30992 - 14448 + 128) >> 8 = 65

Once the bitmap is complete, `OnPreviewVideoReceived(bitmap)` fires the managed event.